**Briefing: the BioKEA session at Code with Claude**

**The session.** "Claude can code, experts still matter: building BioKEA's biodiversity stack" is a Code with Claude session listed on claude.com. It presents the case of a scientist-founder who built BioKEA's full biodiversity discovery stack, with Claude serving as the primary coding partner.

**What was built.** "Stack" here refers to the whole collection of software behind BioKEA's biodiversity discovery work. The session description names four parts of it:

- a sample-to-publication pipeline
- analysis dashboards
- citizen science games
- internal tools

All four belong to the stack that the scientist-founder built while working with Claude.

**What the session covers.** Two subjects are announced. One is practical: the patterns that worked in building the stack with Claude. The other is an argument about where advantage lies once producing code costs little. In the description's words, the session explains "why taste and domain judgment become the real leverage when generation is cheap."

**Whose claim this is.** The point about taste and domain judgment is the session's own thesis, and it carries a condition: it applies when generation is cheap. The title states the same position in two halves. "Claude can code" matches Claude's role as primary coding partner on BioKEA's stack, and "experts still matter" matches the weight that the session gives to judgment in a domain.